**We lost a CA on one install of our Claude Enterprise MCP tunnel, and its entry still shows under Certificates. Does that count as a compromise?**

Not by itself. One entry for a certificate authority (CA) that an install lost is considered accounted for, unless its key could be exposed.

A CA under **Certificates** that nobody can account for is different. In that case, follow the procedure for responding to a compromised tunnel, and do so even if an Owner has already revoked that CA. The same goes for your lost CA if its key could be exposed, because the exception no longer covers it. For research preview tunnels, this guidance applies on release 3.0.0 or later.